**A block on an MCP input request that older Claude Code versions ignored**

Starting with v2.1.105, Claude Code paid no attention to one output field from the hooks that handle MCP requests for user input, and the problem lasted until v2.1.284 fixed it. A hook that relied on that field had no effect through it in those versions. Two events were affected: `Elicitation`, which fires on the server's request, and `ElicitationResult`, which fires after the user's response. The ignored field was the top-level `decision`.